**Vocabulary of eval hill-climbing, term by term**

The terms below describe the `/claude-api hillclimb` workflow, which improves a Claude-powered app in repeated rounds against a measurement that already exists.

**Fixed eval.** This is the set of cases and scoring that measures the app. It is the product of eval-building, which comes first. Hill-climbing picks up at the point where eval-building leaves off: the developer can already measure the app and now wants a number on that measurement to move.

**Round.** One pass of the loop is a round. The eval is run, the failures are read, something in the app's codebase is changed, and the eval is run again. The app changes from round to round, and the eval stays as it was.

**Plateau and budget.** These are the two natural places for the loop to end. Either the score stops moving or the budget is used up. Neither one takes the decision away from the user, who still chooses how many rounds to run and when to stop.

**Process gains.** Scores often rise on the cases that were read while iterating. That rise is part of the work, and it is not reported as the result. Anyone who tunes on the same cases that produce the score is fooling themselves.

**Test-set delta.** The test set holds scored cases that were not used for tuning. The difference between the app's final test-set number and its test-set number at the starting point is the result of the whole climb.